In a RAG (retrieval-augmented generation) pipeline built for Claude, finding relevant chunks is the step that follows extracting text chunks from a document. A chunk is a piece of the document's text. This step looks through all the chunks and identifies the ones most relevant to the user's question, which makes it essentially a search problem. The selected chunks are then placed in the prompt sent to Claude, alongside the question itself.